Ten tools are available to Claude for working in a user's Eraser workspace. Two of them have generation in their names, `generate` and `generateEdit`. The others are `create`, `update`, `delete`, `get`, `list`, `search`, `export` and `selectTeam`. This set of ten is shown under the heading "Tools" on the Claude marketplace listing for Eraser, whose stated purpose is to "Generate, manage, and update Eraser diagrams and files".